The larger Sonnet model is the step up from Claude Haiku 5.5 for ticket routing on the Claude API. Three conditions can prompt a developer to choose it: the classification requires deep subject matter expertise, the set of intent categories is large, or the decision involves complex reasoning. An intent category is a label such as `Order Tracking` that names what the customer wants. Switching is optional, and Claude Haiku 5.5 at `low` effort still suits simple, high-volume classification.